A cost accountant reviewing a draft quote wants to know what figure the assistant uses for a part when it cannot read the part's official cost. In the Claude for Manufacturing plugin, standard cost is not available from Infor M3, because the skills do not call `MMS200MI_GetItmPrice`. The fallback has an order. First comes the last purchase price from `PPS200MI_LstLine`, one of the purchase order calls. After that comes an export or a supplied cost. Whichever figure is used gets labelled with where it came from, and the plugin's rule is that the cost is never zero. The skill is also told to say in its output that this input fell back and why, so he can see which kind of figure he is reviewing.